A salon manager suspects that the automated voice taking her bookings is letting some callers down. A regular mentioned being asked the same thing twice, and she has no time to go through every conversation herself.

Her agent runs on the Synthflow AI voice-agent platform, so the call-review skill in the Synthflow plugin for Claude addresses the problem. The skill audits an agent's recent calls for four things: unresolved outcomes, repetition, dropout and compliance risks. Repetition covers her regular's complaint, and the other checks may bear on calls she never heard about. The plugin reaches the platform through Synthflow's hosted MCP server. Its marketplace listing offers an example prompt of the kind she needs: "Review the last 100 calls for my Appointment Booking agent and flag anything that went wrong."